**Building an egress allowlist for Claude on Google Cloud. Which hosts exist, and does location change them?**

For Claude Models on Google Cloud (Google managed), you can choose a global, multi-region, or regional endpoint, and requests go to one of these Agent Platform hosts:

```
aiplatform.googleapis.com
aiplatform.us.rep.googleapis.com
aiplatform.eu.rep.googleapis.com
{region}-aiplatform.googleapis.com
```

The last line is a pattern in which `{region}` is a placeholder, so allow the concrete hostname that your code calls.

Claude Models on Google Cloud (Anthropic managed) is simpler on this point. Its location is `global`, and its requests go to `claude.googleapis.com`. The choice among global, multi-region, and regional endpoints is a property of the Google managed offering.